Some runs of a museum's exhibit-caption generator end early with exit code zero and half the captions unwritten. The Go program follows a Claude Managed Agents session, and its loop simply finishes without saying why.

One likely gap is the missing error check. An event stream from the Anthropic Go SDK is consumed in three steps: `stream.Next()` advances, `stream.Current()` returns the event, and `stream.Err()` is inspected once the loop is over. Skip the third step and a failed stream looks the same as a finished one.

```go
stream := client.Beta.Sessions.Events.StreamEvents(ctx, session.ID, anthropic.BetaSessionEventStreamParams{})
defer stream.Close()
// send the user message here

for stream.Next() {
    current := stream.Current()
    record(current) // your own function
}
if err := stream.Err(); err != nil {
    panic(err)
}
```

A helper like `record` declares its parameter as `anthropic.BetaManagedAgentsStreamSessionEventsUnion`, the type shared by every streamed session event.